An email that carries only a link to a vendor's portal is not a bill by itself, so Claude is instructed to have the business owner download the invoice or forward the PDF. Mail that lands in an accounts-payable label or folder, or at a `bills@` alias, is richer: it brings a PDF attachment along with context about the sender. One caution applies there, since certain vendors skip the attachment and write the invoice into the body of the message. Both points come from the intake reference of the ap-processor skill in Anthropic's Small Business plugin.